**Thinking of retiring our current OAuth app and registering a fresh one for Claude login. It's the same developer, so the user IDs carry over, right?**

They don't. The `sub` claim in an ID token from signing in with Claude (a Beta Service) is pairwise: every OAuth app receives a different `sub` for the same Claude account, and that includes your own other apps. The value is stable only within a single app, so a person returning through the new app arrives with an identifier that doesn't match the one you stored.

Don't try to derive one value from the other. Treat `sub` as an opaque, case-sensitive string of up to 255 ASCII characters, and don't parse it.